Bookkeepers chat with a reconciliation agent all day, so its developer swaps old turns for a home-written summary and adds an "export to ledger" tool once a client's format is known. Both moves rewrite what Claude already saw. Preserved thinking verifies that the conversation ahead of each replayed thinking block is unchanged, and these two kinds of change have no append-only form (one that adds to the history without altering it) unless a newer beta supplies it.

Two betas do. On-demand compaction, `compact-2026-09-04`, has the API produce the summary. In-message tool definitions, `inline-tools-2026-09-15`, let the export tool arrive inside a message. Availability varies by platform, and for compaction also by model.

Where the needed beta is missing, two approaches remain: measure the effect of the edit and decide whether to accept it, or freeze the content and replay it as first sent.